**Team conventions: managing an agent's tool set on the Claude API**

These rules apply to our warehouse agent, which runs on Claude Sonnet 5.6 and uses the mid-conversation tool changes beta. That feature adds or removes tools between turns through blocks on a system-role message, without losing the cached prefix.

**Rule 1: match the mechanism to whoever makes the decision.** If our code knows the tool set has changed, our code says so. Examples are a shift into audit mode, a label printer coming online and a permission being withdrawn. Tool search is reserved for the case where Claude should pick a few tools out of a large library on its own.

**Rule 2: redefine by appending.** To revise a tool mid-conversation, send beta `inline-tools-2026-09-15` and a `tool_addition` carrying a `tool_definition`. The original `tools[]` is sent unchanged.

```python
{"role": "system", "content": [
    {"type": "tool_addition", "tool": {"type": "tool_definition", "definition": {
        "name": "check_stock",
        "description": "Call this when the user asks how many units are on hand",
        "input_schema": {"type": "object", "properties": {"sku": {"type": "string"}}},
    }}},
]}
```

From this message on, the new `check_stock` takes the place of the earlier one. This works on the Claude API, Claude Platform on AWS, Claude Models on Google Cloud (Anthropic managed) and Microsoft Foundry.

**Rule 3: computer use and browser use go in `tools`.** While the feature is in beta, those two tools cannot be supplied as inline definitions. Declare them up front and add them with a `tool_reference`.

**Rule 4: remove preview-era code.** The header and the block shapes from the earlier previews are both deprecated. Accepted forms are `tool_addition` and `tool_removal` under `inline-tools-2026-09-15` or `mid-conversation-tool-changes-2026-07-01`, and reviewers should flag anything else.